# Three Bubble Leaders on Effort: An Annotated Reading

Three people from Bubble, the no-code AI app development platform, are quoted in its Claude customer case study. Each says something about how much work a task takes, and each is speaking about a different task.

**Zachary Tessler, AI Engineering Lead, on changing model providers**

"Our agent is built in langchain and langgraph, so migrating from other models over to the Claude API itself was a minimal amount of work."

The agent in question is the Bubble AI Agent, the chat assistant in Bubble's editor. Tessler's remark covers the migration alone. The case study says the bigger investment was an evaluation suite, which tested each model swap against quality, latency and cost to make sure nothing regressed.

**Zoe Lapomme, Engineering Manager, on internal engineering**

"It's less about things we couldn't do and more about things that weren't worth attempting before. The effort-to-reward ratio has shifted significantly."

Her subject is Claude Code as used by Bubble's own engineers. She locates the change mainly in which projects justify their cost, more than in what the team was able to do.

**Theo Goldberg, Partnerships Lead, on Bubble's users**

"A Bubble user can connect to the Anthropic API, design a full conversational UI, and ship a Claude-powered product in hours rather than weeks."

Goldberg is describing people who build their own products on the platform, and the time frame is his claim. It spans three activities: connecting to the API, designing the conversational interface and shipping. He followed it with a remark on scale: "The compound effect across six million builders is what excites us most."